Which claude.ai projects were active last week? A developer at a real estate listings portal wants a scheduled job to answer that and hand the IDs to a labeling step, with nobody downloading files.

The Claude Enterprise Analytics API fits, and the job makes two calls because claude.ai has two kinds of project. For projects in the new projects experience, it calls:

```
GET /v1/organizations/analytics/projects
```

This lists projects that had activity in the requested period. For classic projects, it calls Get Chat Project Usage, which lists those with chat activity in the requested period. In both cases the ID is in `project_id`.

The Analytics API must be turned on, and the job needs the `read:analytics` scope. The collected IDs can then go to the project tag endpoints, which are in beta under the header `ce-project-tags-2026-10-09`.